Claude Opus 4.6 raised Shortcut's score on the spreadsheet benchmark built by Fundamental Research Labs, the maker of the AI-powered spreadsheet tool. When Anthropic released the model in February, Shortcut swapped to it with no prompt changes, and the score went from 7.29 to 8.08 out of 10, according to Anthropic's case study of the company.